Grace is a QA lead comparing how Claude Code handles the same set of tasks from week to week on Amazon Bedrock. A run that quietly finishes on a different model would spoil her comparison, so she prefers a visible error if the model goes away.

By default, when Amazon Bedrock rejects a session's model as unavailable to the account, Claude Code can switch the session to another model. Making those rejected requests fail takes two steps, and both are needed.

First, she sets `CLAUDE_CODE_DISABLE_MODEL_ACCESS_FALLBACK=1`. In Bash or Zsh:

```bash
export CLAUDE_CODE_DISABLE_MODEL_ACCESS_FALLBACK=1
```

Second, she removes any fallback model chain she configured, since a chain makes Claude Code switch to its configured fallback. With the variable set and no chain left, a rejected request fails and the session doesn't switch.